# Reference card: three codes from Enterprise Frontier Safeguards requests

These codes can come back from Admin API requests that set up a workspace with customer-owned storage, meaning a bucket of your own used with Enterprise Frontier Safeguards (beta). To attach a bucket is to set a workspace to use it.

## `storage_verification_failed` with an `encryption` check

On Google Cloud Storage, an attach request can return a 400 error that contains these values (other fields omitted):

```json
{
  "error": {
    "details": {
      "error_code": "storage_verification_failed",
      "failed_checks": [{ "check": "encryption" }]
    }
  }
}
```

The bucket's default key differs from the key it had when you activated the bucket.

## `transcripts_storage_required`

This code belongs to a fallback. When an attach request refuses the bucket named in `transcripts_storage`, whatever the error was, you can send the same request with that field left out. If Anthropic accepts it, `safeguards_storage` alone is attached. If the answer is `transcripts_storage_required`, you have two routes: use a bucket that can receive Transcripts and Safety Cases, or contact your Anthropic account team.

## `workspace_created_incomplete`

A workspace create request returns this after the workspace has come into existence. Don't send the request again, since another create adds another workspace. Do what the message says:

| Situation | Action |
| --- | --- |
| The message says to update the workspace (the usual case) | Update the workspace named in `error.details.workspace_id`. |
| The message says to update the workspace, and your organization has Legacy Zero Data Retention (ZDR) | Archive that workspace and create a new one instead. |